**Verification commands in the commerce-agents repository**

`scripts/verify_all.py` in Anthropic's commerce-agents repository runs the basic check line and adds deploy dry runs and web builds. `scripts/smoke_chat.py` runs one live conversation and needs an API key.

```bash
ruff check . && ruff format --check . && pytest && python scripts/check.py
python scripts/verify_all.py
python scripts/smoke_chat.py --vertical travel
```

CI installs from `requirements-dev.txt`, which adds pytest and ruff, on two Python versions. It also builds the eight web apps and confirms that the package names remain unregistered on the public index; the pin files install those packages from their directories, never from the index.